**I'm new to using several Claude projects at once. If one project messages another, I get asked before that happens the first time, right?**

Yes. The first time a Claude project messages another project, you're asked for permission, and the prompt offers two options: "Allow once" and "Always allow". This permission step is part of messaging between projects, the beta feature that Anthropic's Claude changelog announced on December 22, 2026 for individual accounts on Pro, Max, and Ultra plans in the Claude apps. Anthropic notes that the feature may change during the beta.